**`e.pluginName` and `e.path` in `skill.prompt` (Claude Code mods)**

`e.pluginName` and `e.path` are fields on the event `e` that a Claude Code mod's `skill.prompt` hook receives. `skill.prompt` is the event for a skill's text, and these two fields tell the hook which plugin or file the skill came from. Both require Claude Code v2.1.299 or later. This JavaScript hook logs them and passes the event on unchanged with `next(e)`.

```javascript
on('skill.prompt', async ($, e, next) => {
  $.ui.log('skill from ' + e.pluginName + ' ' + e.path)
  return next(e)
})
```